A support lead at a cosmetics brand suspects that the same complaint keeps arriving, but it comes in through five different places, and nobody can tell which messages are most urgent or whether there is a pattern.

The Shopify Customer Support by Chatway plugin, in the Claude marketplace, is aimed at this. Its listing says that it prioritizes tickets and uncovers recurring complaints across these channels:

- website live chat
- WhatsApp Business
- Instagram DMs
- Facebook Messenger
- email

Because the listing names all five, a grievance raised on Instagram and repeated by email falls within what the plugin is described as covering. It works with Chatway conversations and does not have direct access to live orders.